**Claude chats fine in my Code session, but a shell command that calls `api.anthropic.com` can't connect. Why would that be?**

Check your network allowlist. Where the sandbox is running in a Claude Desktop Code session, the network sandbox permits only the hosts named in `allowedEgressHosts`. A shell command or HTTP hook that calls your inference provider, `api.anthropic.com`, or your OTLP collector needs that host in the list like any other.

Claude keeps working because Claude Code's own inference and telemetry connections run outside the sandbox. Add the host your command needs. On a Claude apps gateway, and on Claude Desktop versions before 19.28495.0, put it under the key's earlier name, `coworkEgressAllowedHosts`.